**Q: My claude-code-playground entry mentions another company's service by name. I assume that needs some kind of trademark line?**

Yes. The entry README template in Anthropic's claude-code-playground repository has a "Third-party notices" section with one line for each third-party product, service or mark named in the entry. The template supplies the wording:

```
[Product] is a trademark of [Owner]; use here is descriptive and implies no endorsement.
```

The author fills in the product and its owner and repeats the line for every one that the entry names. When an entry names no third-party products, services or marks, the author deletes the section body and writes "None" in its place.